The `catch` block in a car dealership's inventory assistant never fires. One tool on its Model Context Protocol (MCP) server answers brochure questions with a resource link, which the Claude API doesn't support, and the developer expected an exception to log.

This is how the Anthropic TypeScript SDK treats tools converted by `mcpTools()`. When such a tool returns an unsupported value, for example a resource link or an unsupported MIME type, the beta `toolRunner()` method sends Claude a tool result with `is_error: true` instead of raising `UnsupportedMCPValueError`.

```typescript
import { mcpTools } from "@anthropic-ai/sdk/helpers/beta/mcp";

const { tools } = await mcpClient.listTools();
const finalMessage = await anthropic.beta.messages.toolRunner({
  model: "claude-opus-5-6",
  max_tokens: 1024,
  messages: [{ role: "user", content: "Find the brochure for the hatchback" }],
  tools: mcpTools(tools, mcpClient)
});
```

The exception belongs to two other helpers: `mcpMessages()` and `mcpResourceToContent()` throw `UnsupportedMCPValueError` for the same kinds of value.